# Cursors in push and webhook delivery

In the MCP Events extension (SEP-3415, created 2026-10-05, status Final), a cursor is an opaque, server-defined position that lets a client resume after an interruption. How it reaches the client depends on the delivery mode.

## On a push stream

Each event notification on `events/stream` includes `cursor`, the subscription's position once that event is counted. The client keeps the latest value per subscription and uses it to reconnect. Where an event type has no replay support, the server may send `cursor: null`.

## In a webhook request

The `cursor` passed to `events/subscribe` says where delivery should begin. `null` starts from the present moment. Any other value asks for replay from that position, which the server honors when a durable upstream backs the event type. Ownership rests with the client, because the server does not persist a cursor position per subscription across restarts.

## In a webhook response

```json
{
  "resultType": "complete",
  "id": "sub_a3f1c8e2b0d49f7e",
  "refreshBefore": "2026-02-19T16:30:00Z",
  "cursor": "cursor_start_001",
  "truncated": false
}
```

Alongside the server-derived `id` and the authoritative lifetime grant `refreshBefore`, the response returns a watermark: everything at or before it has been acknowledged or abandoned. While deliveries are in flight it does not move past unacknowledged events, so saving it cannot skip anything. It is `null` for event types without replay.

The watermark matters most when no POSTs arrive. Without it, a long quiet stretch could leave the client with a cursor older than the upstream's retention window. The `truncated` flag is true when delivery started later than the cursor supplied.